Lena is a front-end developer whose product lets a large customer's employees join meetings from a web page. Joining still times out after her contact there switched networks and turned off ad blockers. She wants to know what to check next.

Those two attempts are the first debug steps in the Meeting SDK web timeout reference of the Zoom plugin for Claude, part of Anthropic's knowledge-work-plugins repository. The third step is to open the Network tab in the browser's DevTools and verify that the page and the SDK assets load without 4xx or 5xx errors. This relates to one of the reference's common root causes, CSP or proxy rewriting that breaks SDK resources.

The fourth step applies in an enterprise environment: ask for the organization's allowlist policy for Zoom web traffic. Since Lena's customer is an enterprise, she requests that policy after inspecting the Network tab.